After her agency moved Claude Desktop from a cloud provider to Claude Enterprise, Ines, an account manager, found that Claude on her laptop already had her old notes. She also saw a button offering to bring her notes in, and assumed it would repeat what had already happened.

These are two separate mechanisms. The automatic memory copy runs where Anthropic has turned on memory migration for the organization and `importThirdPartyHistoryIntoOrgUUID` is deployed. It copies notes word for word into Claude Enterprise on the same computer. **Add to memory**, in **Settings > Privacy > Import**, is a step Ines takes herself once the organization's memory settings are in place, and it saves notes to her Claude account in Claude's own words. If she wants the notes in her account, **Add to memory** is the one that does it.